The general counsel of a physician group has blocked out several weeks to negotiate a health-data contract with Anthropic and has started marking up clauses she hopes to change.

For eligible Claude Enterprise organizations, no sales or legal cycle is required. HIPAA can be enabled directly from organization settings, and the Business Associate Agreement (BAA) is part of that flow as click-to-accept, with no separate document to sign and return. When the Primary Owner clicks "Accept and Enable HIPAA," that click constitutes acceptance of the BAA. Her markups have no place in this route, because the BAA offered through the self-serve flow is a standard agreement and can't be modified. The BAA and the Implementation Guide must still be reviewed before accepting, since the transition is irreversible.